Tomás, who heads communications at a regional hospital network, is deciding whether staff should draft company messages with Claude. Before agreeing, he wants to understand what Claude is told to do between receiving a request and producing a draft.

The internal-comms skill in Anthropic's anthropics/skills repository on GitHub gives Claude three steps for writing any internal communication. First, Claude identifies the communication type from the request. Second, it loads the appropriate guideline file from the skill's `examples/` directory. Third, it follows that file's specific instructions for formatting, tone and content gathering. So if one of Tomás's staff asks for a company-wide newsletter, the steps lead Claude to recognize it as a newsletter, load `examples/company-newsletter.md`, and write according to that file's instructions on how the piece should look, sound and be gathered.